**We don't have our own red team. We hire an outside firm to pen test our systems, and we'd like those tests to use Claude. Should we be the ones applying for Red Team Access?**

No, the testing firm should apply. Under Anthropic's Cyber Verification Program (CVP), when an organization relies on outside testers, the application comes from the firm that does the testing. Red Team Access is the tier for authorized penetration testing, red teaming, and adversary emulation, and it's meant for penetration testing firms and in-house red teams whose core work is offensive.

Your firm should also know that security work for customers counts as external use, which needs a separate approval after its internal-use approval.